**Okay, the `org:admin` rule exists in the Claude Console and my infra repo's workflow points at it. What is that workflow now allowed to manage?**

It can create and manage federation issuers and workspace-scoped federation rules through the Workload Identity Federation (WIF) endpoints under `https://api.anthropic.com/v1/organizations/`. An issuer registers an OIDC identity provider, and a rule binds an issuer to a service account.

With an Anthropic SDK or the `ant` CLI, the configured federated client is enough, because it exchanges the workload's identity token itself. With curl, the workload performs the exchange and keeps the minted token in `ANTHROPIC_AUTH_TOKEN`, sending it in the `authorization: Bearer` header.

Expect limits. A federated token acts as a service account and can't perform every WIF operation. Rules that grant `org:admin` have to be created by a person in the Console.